A quick model can write far more tokens, a capable one can finish in fewer turns, and either effect changes how long real work takes on the Claude API. A fair latency comparison of Claude models has to capture these effects, so each candidate runs on the eval and its output tokens per task are displayed next to its timing. The timing figure to use is seconds per completed task.